`POST`, `GET` and `DELETE` are the three HTTP methods used by the Claude Platform Skills API, and they divide its eight operations as follows.

| Method | Count | Operations |
|---|---|---|
| `POST` | 2 | Create Skill, Create Version |
| `GET` | 4 | List Skills, Get Skill, List Versions, Get Version |
| `DELETE` | 2 | Delete Skill, Delete Version |

Within each row, half of the operations act on skills and half act on the versions nested under a skill.